`DELETE /v1/compliance/apps/projects/{project_id}` and `DELETE /v1/compliance/apps/chats/files/{claude_file_id}` can return a 403 that has nothing to do with scopes. In the Claude Compliance API, when the target is a project in the new projects experience or one of that project's files, an organization's compliance settings can refuse the delete. The two calls phrase the refusal differently, so identify the response by `error.details.error_code` instead of the message.